**Q: Since PKCE exists for apps that can't hold secrets, the Zoom plugin's server-side token example leaves out the client secret entirely, right?**

No. In the Zoom plugin's PKCE guide (in Anthropic's knowledge-work-plugins repository), the server-side token exchange sends the client credentials along with the `code_verifier`, the random secret the app generated at the start of the flow. The request to `https://zoom.us/oauth/token` carries an `Authorization: Basic` header whose value is the base64 encoding of `ZOOM_CLIENT_ID:ZOOM_CLIENT_SECRET`, and it sets `Content-Type: application/x-www-form-urlencoded`:

```javascript
headers: {
  'Authorization': `Basic ${Buffer.from(
    `${process.env.ZOOM_CLIENT_ID}:${process.env.ZOOM_CLIENT_SECRET}`
  ).toString('base64')}`,
  'Content-Type': 'application/x-www-form-urlencoded'
}
```

That example runs on a server and reads both values from environment variables. The guide classes backend servers as confidential clients, which can store secrets.